**Q: Hi! I'm starting a brand-new MCP client this week and want it to be complete. Is it worth adding roots, sampling and logging support?**

Generally not. SEP-2577, a Model Context Protocol (MCP) proposal created on 2026-04-14 with the status Final, deprecates all three features: Roots (directory and file guidance for servers), Sampling (servers requesting LLM completions from the client) and Logging (structured log messages from server to client). It says that new implementations SHOULD NOT add support for them.

There is one exception: adding support is acceptable when it is needed for backward compatibility with existing counterparts. If your client must work with an existing server that relies on `sampling/createMessage`, for instance, implementing Sampling falls under that exception. Check the current MCP specification as well, since it holds the authoritative requirements.